# Briefing: what the On-Call Kit's connections are allowed to do

**Subject.** The access rules in the `STACK.md` template of Anthropic's On-Call Kit (anthropics/oncall-kit), a reference implementation for running Claude in an incident channel. In `STACK.md`, a binding links a capability, such as `metrics` or `pager`, to a connected tool.

**Baseline.** The template's Access posture section begins: "All bindings are read-only, always." Write credentials to monitored systems are not supported by the kit. Sending a page through the `pager` capability is the single outbound action that a binding may carry.

**Feature flags.** The `flags` binding, which points at the feature-flag tool, follows the same read-only rule. Flag changes are used as timeline events during triage. A ramp-down is put forward as a plan, and a human carries it out.

**The one exception.** A team can opt in to the alert-editor extension. When `ONCALL.md` records that opt-in, the `metrics`/alerting binding may hold a credential for creating rules, and that credential is additive-only. No other departure from read-only access is permitted. `STACK.md` states either that the team has not opted in, or the date on which it opted in and the name of the credential.

**Evidence in the table.** The Probe result column shows what `oncall-setup` verified for each binding and what it left untested. The placeholder for `flags` reflects the access rule directly:

```
✅ read flag states + change history; NOT tested: writes (none permitted)
```

For `pager`, the placeholder reports that the last 5 incidents were read and that creating pages was not tested.